# Worked example: a risk question about a financial report

This example follows one question through Retrieval Augmented Generation (RAG), the technique of cutting a large document into smaller pieces, known as chunks, and giving Claude only the most relevant ones in place of the whole document.

**Step 1: split the document.** A lengthy financial report is divided into six chunks: Strategy Outlook, Risk Factors, Balance Sheet, Auditor's Report, Key Performance Indicators and Market Data.

**Step 2: analyze the question.** A user asks, "What risk factors does this company have?" The system works out that the user is looking for information about company risks.

**Step 3: find the relevant chunks.** The system identifies and retrieves the "Risk Factors" chunk.

**Step 4: include only those chunks in the prompt.** The question goes in `user_question` tags and the retrieved text goes in `financial_document` tags:

```
Answer the user's question about the financial document.

<user_question>
What risk factors does this company have?
</user_question>

<financial_document>
[text of the Risk Factors chunk]
</financial_document>
```

Claude receives focused context, and the other five chunks are left out of this prompt.

The selectivity of step 4 carries a risk. Retrieved chunks might not contain all the context that Claude needs for an answer. If something necessary for the risk question were written in the Market Data chunk and the system retrieved only Risk Factors, that material would be absent from the prompt.